`idc-quanta` is the single item named under "What's included" on the Claude marketplace listing for the IDC Quanta plugin. Its description opens with the words "IDC market intelligence and technology sourcing, grounded in live IDC data." The plugin that contains it requires an IDC subscription.